**Q: My Zoom app has to hand a shared space over to a new owner and also upload custom emojis. I think `chat:write` handles both. Is that correct?**

Yes. Transfer shared space ownership and Add a custom emoji are both listed under the classic OAuth scope `chat:write` ("Manage Chat Message Info") in the scopes reference of the Zoom plugin in Anthropic's knowledge-work-plugins repository.

The same scope covers creating and deleting shared spaces, updating their settings, adding and removing members, promoting members to administrators and demoting administrators to members. It also includes Move shared space channels, Delete a custom emoji, Delete a chat file and Perform operations on the message of channel.